Tool calls found in the event history after reconnecting to a Claude Managed Agents session fall into two groups. A call that already has a result, or that the client's own record shows it started, must not be started. The client answers all of the remaining calls. The history comes from `events.list()`, while the record of started calls is the client's own.